**Questions and answers about the official Bigdata.com plugin**

*Which plugin in the Claude plugin marketplace is powered by Bigdata MCP?*
The Bigdata.com plugin. According to its entry on claude.com, the tools it supplies are "powered by Bigdata MCP."

*What does the Bigdata.com plugin offer?*
The marketplace description lists three things: financial research, analytics, and intelligence tools. Someone browsing the Claude plugin marketplace for financial research tooling would find it described in those terms.

*Is it described as official?*
Yes. The description on its marketplace page opens with the words "Official Bigdata.com plugin," so the listing itself identifies it as the official plugin for Bigdata.com.

*How do the names Bigdata.com and Bigdata MCP relate?*
In the listing, Bigdata.com is the title of the plugin, while Bigdata MCP is what powers the plugin's research, analytics and intelligence tools.

*Where is the listing, and how many installs does it show?*
The entry is at https://claude.com/marketplace/plugins/bigdata-com. At the time the page was captured, it displayed 1,872 installs.